Image builds for TLS interception have their own prerequisites in a Claude Enterprise MCP tunnel deployment. When you build tunnel images for a forward proxy that intercepts TLS, you need Docker, cosign 3 or later, and a container registry. You also need to have picked a certificate option, and to have your network team's copy of the forward proxy's root certificate authority (CA) certificate.